**Q: I normally steer tool use with `input_examples` and a forced `tool_choice`. Do those work for the computer use toolset?**

Neither does. For `computer_toolset_20260801` and `browser_toolset_20260801`, the Claude Messages API returns an `invalid_request_error` in each of these cases:

- `input_examples` is on the toolset entry.
- `strict: true` is on the toolset entry.
- `tool_choice` has type `tool` and names the toolset or one of its members.

The `tool_choice` types you can use are `auto`, `any` and `none`, so there is no way to force one particular member call. Anthropic defines the members' names, descriptions and input schemas. What you can adjust is which members are offered, through `enabled` in the entry's `configs`.